**Q: I'm writing my own token issuer for Workload Identity Federation with the Claude API. Which claims can't I skip, is there a size cap, and what if my server clock drifts a bit?**

Three claims are mandatory in the `assertion` JWT that you send for exchange. `sub` must be present. `iat`, the issue time, must be present and not in the future. `exp`, the expiry, must be present and in the future.

The size cap is 16 KiB for the whole JWT, which matters if your issuer adds many custom claims.

For clock drift, Anthropic allows a 30-second leeway on `exp`, `nbf` and `iat`. A clock that is a few seconds fast stays inside that window, while an `iat` two minutes ahead of the real time does not.